For Claude to analyze the positions a user really holds, it needs to see that user's account records. Five kinds of record serve this purpose: portfolio, unrealized gain/loss, watchlists, trading journal and trade summary. Claude reads them from the user's Invezgo account through the Invezgo connector, a Claude marketplace plugin for Indonesian stock market data whose tools are all read-only.